**The Model Hardware Standard (MHS)**

The Model Hardware Standard, abbreviated MHS, is a shared specification for AI agents to safely operate physical devices. The devices it addresses are those found in laboratories and in manufacturing. Anthropic announced it as a research preview on Aug 27, 2026.

*Parallel operation.* MHS lets AI agents run several lab and manufacturing instruments in parallel rather than one at a time. Anthropic gives three examples of such instruments: microscopes, liquid handlers and robotic arms. The three are offered as illustrations and not as a complete list.

*Integration time.* Anthropic says that integration work usually takes weeks or months, and that MHS cuts this work to hours or minutes. Both the usual duration and the reduced duration are Anthropic's own figures.

*Limits of the model.* Alongside these capabilities, Anthropic gave a caution about Claude. As of the August 2026 announcement, Claude's spatial and physical reasoning has limits that still require expert oversight. The statement concerns Claude in general and does not single out a model version. An agent that runs a robotic arm and a microscope in parallel through MHS is therefore still subject to that caution: the specification is meant to support safe operation of the devices, and experts still need to oversee the work.